Before uploading a root to an MCP tunnel in Claude Enterprise, count the certificates in the file and look at its size. There should be only one certificate, in PEM encoding, and the limit is 8 kB. If an administrator has concatenated two certificates into the same file, the file doesn't qualify. These checks come from the file requirement for the certificate authority (CA) certificate that you bring to the tunnel.